# Review notes: a proposal to rewrite an MCP App in React

**The proposal.** A team maintains a small MCP App, an interactive HTML interface that its Model Context Protocol (MCP) server returns for display in the chat. The app is written in plain JavaScript. One engineer proposes a rewrite on three grounds: MCP Apps require React, every app must use the `App` class, and the app should reach its host over HTTP.

**On the framework.** React is optional. MCP Apps rest on standard web primitives, so any framework works, and so does none. The modelcontextprotocol/ext-apps repository has starter templates for React, Vue, Svelte, Preact, Solid and vanilla JavaScript. The last of these, `basic-server-vanillajs`, matches the team's current approach. The templates demonstrate recommended patterns, but they are examples and impose no requirement.

**On the `App` class.** This class comes from the `@modelcontextprotocol/ext-apps` package and is a convenience wrapper. A team that prefers to avoid dependencies, or that needs tighter control, can implement the postMessage protocol directly. Adopting the wrapper is a reasonable choice, yet the proposal is wrong to call it mandatory.

**On the transport.** MCP Apps speak their own dialect of MCP. It uses JSON-RPC, as the core protocol does, but it travels over postMessage instead of stdio or HTTP. Code that implements the protocol by hand will meet two sorts of message: those shared with regular MCP, for instance `tools/call`, and those specific to apps, for instance `ui/initialize`.

**Outcome.** None of the three grounds forces a rewrite. If the team wants React for its own reasons, `basic-server-react` is the template to start from.